**Does the root directory belong in its own listing?**

*I'm modeling my handler's output for Claude's memory tool on Anthropic's example. For a `view` of `/memories`, do I list only the children? And how deep does it go?*

The example includes the root. After a header line, `/memories` itself comes first, followed by its files, and each entry is a size, a tab, and a path. The `content` of the `tool_result` block is:

```text
"Here're the files and directories up to 2 levels deep in /memories, excluding hidden items and node_modules:\n4.0K\t/memories\n1.5K\t/memories/customer_service_guidelines.xml\n2.0K\t/memories/refund_policies.xml"
```

As the header says, the listing reaches up to 2 levels deep and omits hidden items and `node_modules`. Your application builds this string, because the memory tool is client-side and Claude only requests the view.